Before a research team tries automated drafting of quarterly notes, their platform engineer, Olu, needs to know what to have installed and what he can skip. The earnings-analysis skill, shipped in the earnings-reviewer plugin of Anthropic's financial-services repository, lists two required dependencies and one optional one.

Python with matplotlib, pandas and seaborn is required for chart generation, which supplies the report's 8-12 charts. The DOCX skill is also required, because it handles report creation and the primary deliverable is a DOCX file. The XLS skill, used for model updates, is optional and not required for earnings updates. Olu therefore prepares Python with those three libraries plus the DOCX skill, and adds the XLS skill only if the team wants the optional XLS model update.